While adding a home-grown "rebuild the menu" action to an agent, a developer at a restaurant ordering kiosk vendor copies the approval setting from the built-in tools and nests it the same way. A teammate says the nesting is wrong.

The teammate is right. In Claude Managed Agents, the `agent_toolset_20260401` entry sets its `permission_policy` inside `default_config`. A custom tool (`type: "custom"`) takes `permission_policy` directly on its own entry in `tools`. The `tools` array for `client.beta.agents.create` in TypeScript shows both placements:

```typescript
tools: [
  {
    type: "agent_toolset_20260401",
    default_config: { enabled: true, permission_policy: { type: "auto" } },
  },
  {
    type: "custom",
    name: "rebuild_menu",
    description: "Rebuild one store's menu",
    input_schema: {
      type: "object",
      properties: { store: { type: "string", description: "Store name" } },
      required: ["store"],
    },
    permission_policy: { type: "auto" },
  },
],
```

Under the `auto` policy, a call can pause for approval. A run that nobody is watching should answer `deny`, and no run should answer `allow` to every paused call.